The `diagnostics` object in a Claude API request works as a per-request switch for cache diagnostics, the feature that compares consecutive requests to explain prompt cache misses. When it is present, the API stores a fingerprint of the request. When it is absent, the API stores nothing, and the next request has no fingerprint of that turn to be compared against. For that reason the object belongs on every turn of a conversation, the first one included, where `previous_message_id` is simply `null`.